"Client-side pruning" names the practice of reducing bulky tool results to one-line extracts in an application's own message history once a phase of work is complete. It rewrites earlier turns of the Claude API conversation. On Claude models that run the preserved-thinking check, which compares the conversation as sent, the rewrite invalidates every thinking block that follows it. Anthropic's preserved-thinking migration guide lists this case as having no workaround, and the Preserved thinking page identifies the affected models.